**Q: So I've checked my signature over and over, and joining a passcode-protected Zoom meeting from the web still fails like it's an auth problem. What else could it be?**

Check how you spelled the passcode key. In the Zoom Meeting SDK's Web Client View, where you call `ZoomMtg.join`, the key is `passWord`, with a capital W. The Meeting SDK Signature Playbook in the partner-built Zoom plugin for Claude flags this as a web-specific gotcha: if the meeting has a passcode and that key is missing or misnamed, the join fails in a way that looks like authentication trouble. An all-lowercase spelling counts as misnamed, so a correct signature can end up blamed for what is really a one-letter mistake.